`state` is the field of a TypeScript Agent SDK `session_state_changed` message that says what the session is doing. `running` means the session is working. `idle` means Claude Code is waiting for the next prompt. `requires_action` means the session has sent the host a request, such as a permission prompt, and is blocked until it gets an answer. The messages arrive only with `CLAUDE_CODE_EMIT_SESSION_STATE_EVENTS=1` set.

```typescript
if (message.type === "system" && message.subtype === "session_state_changed") {
  if (message.state === "requires_action") console.log("Waiting on the host");
}
```